Early turn endings in Claude Fable 5.1 take two forms when no prompt nudges the model to finish. It sometimes narrates the upcoming step ("Next, I'll …") without taking it, or requests permission for a step the original request already included ("Shall I apply this?"). The user must then answer "continue" or "go ahead." That rhythm suits pair programming and other human-in-the-loop work, where a person takes part throughout. Complex asynchronous workloads on the Claude API call for a system prompt nudge not to end the turn before the work is done.